**Q: We might add several MakeBox plugins for GoHighLevel over time. My understanding is that a single plan covers the lot, with no separate plan per plugin. Have I got that right?**

Yes, going by the listing for Appointment Booking for GoHighLevel in the Claude marketplace. It states: "One MakeBox plan covers all the tools and all MakeBox plugins for GoHighLevel." That sentence covers two things. The first is the full set of MakeBox tools for GoHighLevel, which the listing counts at more than 700 actions. The second is every MakeBox plugin for GoHighLevel, of which Appointment Booking for GoHighLevel is one. The claim concerns the MakeBox plan and is limited to MakeBox's tools and plugins for GoHighLevel.